**I'm writing a pre-flight check for rollbacks of self-hosted Claude Managed Agents. Which grant-related settings should it flag as startup blockers?**

Flag two, each with its own condition. Both belong to workload authorization grants, the beta feature through which your server trades a signed grant for a per-agent OAuth access token.

- `agent_identity.wag`: a blocker when the target is release 0.17 or earlier. Those releases lack grants and can't start while it's set.
- `client_id` under `agent_identity.wag`: a blocker on any release that lacks `client_id` under that setting. Such a release can't start while `client_id` is set.

Your check therefore needs two facts about the target release: whether it has grants at all, and whether it has `client_id` under `agent_identity.wag`. A yes to the first doesn't settle the second.